**Q: I'm writing the token check for our backend. What should I expect in the token that the Claude Office add-in sends?**

A: With the manifest keys `entra_scope` or `gateway_auth_source=entra`, the add-in sends an Entra access token as `Authorization: Bearer`. The claude-for-msft-365-install plugin lists these expected values:

| Item | Expected |
|---|---|
| `iss` (issuer) | `https://login.microsoftonline.com/<tenant-id>/v2.0` |
| `aud` (audience) | your Application ID URI, `api://<app-guid>` |
| `scp` (scopes) | the scope or scopes you exposed, space-separated |
| JWKS (signing keys) | `https://login.microsoftonline.com/<tenant-id>/discovery/v2.0/keys` |

US Gov tenants differ: their issuer and JWKS addresses use the `login.microsoftonline.us` host. The keyless direct Foundry path also differs, because Azure validates the token there.